We built a product on Claude and would love to see it on Claude Marketplace. Is it a self-serve thing where we just publish, or is there a gate?

There is a review. To be listed among the agents and products on Claude Marketplace, you submit your product, and Anthropic's team reviews it for eligibility. Anthropic describes what it lists as Claude-powered products built for the needs of enterprise customers. That gives you two traits to check in your own product before submitting: it should be powered by Claude, and it should be built with enterprise customers' needs in mind. Submitting starts the eligibility review.